How much detail an owner receives depends on how they ask. Someone saying "quick snapshot before a call" is given a tighter report than someone casually asking "how are we doing," who gets a fuller one. Either way, the structure comes from the exact template in `reference/output_template.md`, with no header shown for a connector that wasn't available and no section lacking real data. These composition rules are part of the business-pulse skill in Anthropic's small-business plugin, kept in the repository anthropics/knowledge-work-plugins.